# Worked example: setting Claude Code policy for Claude Desktop users

An administrator manages laptops through MDM, and the staff use the Claude Desktop app. Claude Desktop is an embedding host: it launches Claude Code, as IDE extensions and Agent SDK apps do, and a host can supply managed settings through the SDK `managedSettings` option. These are called parent settings.

**Decision one: honor the host's settings.** Because the MDM policy is an admin source that supplies the policy, Claude Code can ignore parent settings by default. The administrator wants them combined, so `parentSettingsBehavior` is set to `"merge"` in the highest-priority managed source.

**Decision two: limit what the host can grant.** Claude Code filters parent settings, but filtering alone lets the host's permission allow rules and sandbox allowlists apply. The `allowManaged*Only` locks address that, and the administrator begins with `allowManagedPermissionRulesOnly`. Keys such as `availableModels` are not covered by the locks and need separate review.

**Side effect.** Cowork sessions in Claude Desktop run on Claude Code using allow rules Cowork provides for working folders. The lock strips pre-approval from edits there. In sessions that ask before edits, Cowork cannot show the prompt, so Claude reports writes as blocked, blaming a protected location or a path outside the connected folder.

**Decision three: allow the folders in policy.** Users here connect folders under `~/CoworkProjects`:

```json
{
  "parentSettingsBehavior": "merge",
  "allowManagedPermissionRulesOnly": true,
  "permissions": {
    "allow": ["Edit(~/CoworkProjects/**)"]
  }
}
```

On this fleet the keys go into the MDM policy, the source Claude Code selects, rather than a separate file. An absolute path would take the `//` form. After deployment, a new Cowork session can save files under that folder.